Juno, the AI health assistant for people with chronic illness, moved from Claude Sonnet to Claude Opus for a user's first conversation. It reported that the change lifted conversion by 3 to 4%. The explanation given in Anthropic's case study on Juno is that new users reached a moment of value sooner. In Juno's mix of models, Claude Sonnet carries the everyday check-in conversations.